**The Crypto.com plugin for Claude only has a single price-lookup tool, right?**

No. The Crypto.com plugin in the Claude marketplace lists nine tools. Their names, with the capitalization that the listing uses, are:

- `get_trades`
- `get_mark_price`
- `get_instruments`
- `get_instrument`
- `get_index_price`
- `Get_candlestick`
- `Get_tickers`
- `Get_ticker`
- `Get_book`

The first five begin with a lowercase `get_`, while the last four start with a capital `Get_`. Two of the names come in both plural and singular forms: `get_instruments` sits beside `get_instrument`, and `Get_tickers` beside `Get_ticker`. Price alone appears in two separate names, `get_mark_price` and `get_index_price`.